**What sits behind a Claude connector**

When people using Claude see a connector, the thing behind it is a program that supplies tools for Claude to call. That program is an MCP server. A developer who wants Claude to be able to run some function, for example rolling dice and returning the total, writes an MCP server that offers the function as a tool. To the person chatting with Claude, the result appears as a connector.